**Made up a tag name in my request and got an error**

*New here. I figured I could group our Claude usage report by any label, so I typed one in. The response was a `400`.*

A label typed into the request doesn't create a tag. With the Usage and Cost Analytics API's beta reports by project tag (beta header `analytics-usage-cost-2026-08-24`), grouping by a tag key that your organization hasn't created returns `400`. Open the tags page in claude.ai at https://claude.ai/admin-settings/tags and compare the key in your request with the tag's name there.

If the key is correct, consider access: the same status comes back when the organization doesn't have access to project tags. The support article "Track spend by cost code with project tags" covers who has access.